**I assumed every MCP tunnel token leak in Claude Enterprise gets the same revoke-and-rotate routine. Are there situations where I should begin somewhere else?**

There are two, and you check them in order before the standard steps.

First, look at the tunnel's page in claude.ai. If it shows a **Beta** badge or a **Beta token**, or if it has no **Connect tokens** section, start with the response for a research preview tunnel.

Second, consider how far the exposure could reach. The standard steps cover one kind of token, either setup or connect. When both kinds could be exposed, or anything else such as stored keys, a host, or an Owner's account, check the criteria for responding to a compromise.